**Setting up domains, SMTP, SSO and allow/block entries in Phished from Claude**

Configuring a Phished tenant (a user's own Phished environment) from Claude can involve adding a domain, an SMTP profile, an SSO configuration or an allow/block list entry. Each of these has a dedicated tool: `create-domain`, `create-smtp-profile`, `create-sso-configuration` and `create-allow-block-list-entry`, in that order. The four configuration tools come with the Phished connector, which Claude Marketplace lists on claude.com.